**Worked example: answering a teammate's questions about a Bedrock integration**

A team has a Python script that uses Anthropic's Python SDK to reach Claude Opus 4.6 on the `bedrock-runtime` endpoint of Amazon Bedrock. The `us.` prefix on the model ID selects the US regional endpoint.

```python
from anthropic import AnthropicBedrock

client = AnthropicBedrock(aws_region="us-west-2")

message = client.messages.create(
    model="us.anthropic.claude-opus-4-6-v1",
    max_tokens=256,
    messages=[{"role": "user", "content": "Hello, world"}],
)
```

The SDK for this model is installed with `pip install -U "anthropic[bedrock]<2"`, because models numbered 4.6 or lower on this endpoint don't support API version `2026-10-21`, which the latest SDK sends by default.

A new engineer reads the script and asks what Anthropic says about pricing for such calls. The lead points to "Cloud platform pricing" in the Claude Platform documentation, which holds Anthropic's own pricing details for this case.

Her next question is whether AWS documents the subject too. It does so in two places. The Bedrock pricing guide at https://docs.aws.amazon.com/bedrock/latest/userguide/bedrock-pricing.html is AWS's pricing documentation, and https://aws.amazon.com/bedrock/pricing/ is the Amazon Bedrock pricing page, on which AWS lists Bedrock pricing, Claude models included.

Finally, she recalls an AWS announcement about a Sonnet model and asks how to find it. The lead names the AWS blog post "Introducing Claude Sonnet 4.5 in Amazon Bedrock," at https://aws.amazon.com/blogs/aws/introducing-claude-sonnet-4-5-in-amazon-bedrock-anthropics-most-intelligent-model-best-for-coding-and-complex-agents/, and notes that its subject is Claude Sonnet 4.5, a different model from the Claude Opus 4.6 that the script calls.